`resources.memory_store` is the part of the Anthropic Terraform provider's `anthropic_beta_deployment` resource that attaches a memory store to a deployment, which is a configured instance of an agent. Its three attributes, `access`, `instructions` and `memory_store_id`, are all optional. The `memory_store_id` is a String of the form `memstore_...`, and the store it names must belong to the caller's organization and workspace.

```terraform
memory_store = {
  memory_store_id = "memstore_..."
  access          = "read_write"
  instructions    = "<guidance for the agent>"
}
```